A team that wants dashboards, alerting and analytics for Claude API usage and cost can avoid writing custom code by adopting a ready-to-use partner integration. Cost tracking and forecasting point to CloudZero, and attribution to Jira work items points to Tempo. LLM Observability with automatic tracing and monitoring comes from Datadog. An agentless setup with out-of-the-box dashboards and alerts comes from Grafana Cloud, while querying and visualization through OpenTelemetry come from Honeycomb. Two partners are FinOps platforms: cloud and AI cost management is covered by Harness, and LLM cost and usage observability by Vantage.